Preserved thinking may require adjustments to Messages API integrations that rewrite earlier turns mid-conversation. Context compaction, injected system reminders, and changing tools mid-session are examples. The rule returns an error by default when context preceding a thinking block (Claude's encrypted reasoning record) changes. It holds for all accounts on Claude Fable 5.2 and Claude Mythos 5.2, and for accounts created on or after August 31, 2026 (00:00 UTC) on Claude Fable 5.1, Claude Opus 5.5, Claude Sonnet 5.5, and Claude Haiku 5.5. Users of Claude Code, Claude Cowork, or Claude.ai have nothing to change.